Nadia, a freelance translator, pays for Claude Pro and has just been added to a client agency's Team plan. She wants to know whether the same privacy information covers both accounts.

It does not, because Anthropic sorts its products into two groups. Claude for Work is the name for an organization's Team or Enterprise plan, and it is one of Anthropic's commercial products, along with the Anthropic API. Claude Free, Pro and Max are consumer products, and that remains true when accounts on those plans use Claude Code.

Privacy information for the consumer products is published separately from the information on commercial products. For her agency account, Nadia should read what Anthropic says about Claude for Work. For her personal Pro account, she should look up the consumer material.